**Document Tools and Workspace Tools in the iManage Work Connector for MCP**

The iManage Work Connector for MCP is offered through the iManage Work listing in the Claude marketplace (claude.com/marketplace/plugins/imanage), whose tagline reads "Governed knowledge. AI ready." Its purpose, in the listing's words, is that it "securely connects governed iManage content to Claude." MCP is the open protocol that the connector uses for this.

Of the connector's 14 tools, nine name either documents or workspaces. Placing those two groups side by side shows where they mirror each other and where they differ.

| Word in the name | Document tool | Workspace tool |
|---|---|---|
| profile | `get_document_profile` | `get_workspace_profile` |
| recent | `get_recent_documents` | `get_recent_workspaces` |
| download | `download_document` | none |
| versions | `get_document_versions` | none |
| rows | `get_rows_from_csv_document` | none |
| templates | none | `get_workspace_templates` |
| search | none | `search_workspaces` |

The document column holds five tools and the workspace column holds four. Two pairs match, the profile pair and the recent pair. Downloads, versions and CSV rows are named only on the document side, while templates and search are named only on the workspace side.

Five tools mention neither documents nor workspaces in their names: `fetch`, `get_container_children`, `get_libraries`, `get_user_information` and `search`. Together with the five document tools and the four workspace tools, they bring the total to 14.